The kind of task points to the right effort level in the Claude app's model menu. Work that demands the deepest reasoning and most thorough analysis available calls for Max. When quality and speed both matter and you want the best overall balance between them, the choice is High. For routine jobs, or whenever making your usage last longer is the priority, pick Low or Medium.